The most common message in a veterinary supplier's catalog tool is "go ahead." Staff hand an agent on Claude Fable 5.1 a batch of product descriptions to update, leave for other work, and return to find "Shall I apply this?" or "Next, I'll …" with the rest undone.

Without a nudge, Claude Fable 5.1 sometimes narrates its next step, or seeks permission for something the original request already covered, and ends its turn there. In pair programming and other human-in-the-loop work that pause is suitable. In complex asynchronous workloads like this one, it leaves the model's long-horizon capability underused.

The remedy goes in the system prompt, as two additions. The first tells the model it is operating autonomously, should not ask about work already requested, and should carry out the steps it has stated. The second makes the user's request the scope of the deliverable.